**My understanding is that Claude never views the password or one-time code when it signs in through 1Password, and that it doesn't keep access afterward. Is that correct?**

Both points match how Anthropic describes the 1Password integration for Claude, announced in beta on July 16, 2026. 1Password does the filling itself: it enters the login or the one-time code outside Claude's view, so Claude gets past the sign-in without seeing those values. Access is also tied to the browser task that needed the sign-in. When that task ends, the access ends with it.